Planning a first trial of agent-written code on a sensitive system, a team lead wanted a worked example of scope, inputs and checks. Optiver's pilot, described in Anthropic's case study on the trading firm, supplies one. In May, Optiver tried the approach on a single exchange connection, the link its systems need in order to trade on an exchange. It used Claude Code with Claude Opus 4.6 and then Opus 4.7, inside a Python framework of its own. The agents received the exchange's protocol specification along with tools to build the component. Their output was checked against captured message traffic and against non-production tests, and engineers reviewed it before exchange certification.